# Comparing egress modes by what a sandbox tests

The `egress.mode` value in `cma-values.yaml` sets what a sandbox pod can reach in self-hosted Claude Managed Agents on Kubernetes. It also decides which destinations the pod probes at startup. If a connection that should be blocked succeeds, the sandbox doesn't start.

| Destination tested | TCP ports | `publicInternet` | `gateway` | `closed` |
| --- | --- | --- | --- | --- |
| `1.1.1.1`, `2606:4700:4700::1111` | 53, 80, 443 | No | Yes | Yes |
| Servers in the pod's `/etc/resolv.conf` (cluster DNS) | 53 | No | No | Yes |
| Node and cloud DNS addresses | 53 | No | Yes | Yes |

All three modes also test the cluster's API Service and cloud metadata services.

The last row covers NodeLocal DNSCache at `169.254.20.10`, Google Cloud's DNS at `169.254.169.254`, Amazon VPC's DNS at `169.254.169.253` and `fd00:ec2::253`, LocalDNS on Azure Kubernetes Service (AKS) at `169.254.10.10` and `169.254.10.11`, and Azure's DNS at `168.63.129.16`.

Two matters fall outside the table.

**Pings.** No mode closes this path on a network plugin that lets pings bypass network policies, as kube-router in k3s does. Sandbox code on such a cluster can ping data to any address, so pings need their own test.

**The cost of choosing late.** Moving an existing install to `closed` permanently deletes the `/workspace` files of every session, finished sessions included. Wait for running sessions to end, copy the files that you need, remove the sandboxes of earlier sessions, and only then upgrade:

```bash
helm upgrade cma kubernetes/chart --namespace cma -f cma-values.yaml --wait
```

A first install that already has the `closed` values uses the normal sandbox chart install and needs none of that preparation.